# Annotated reading: the four design dimensions in `<frontend_aesthetics>`

The core of Anthropic's roughly 400-token `<frontend_aesthetics>` prompt, published on November 12, 2025 in "Improving frontend design through Skills," is a list headed "Focus on:". It has one entry each for typography, color and theme, motion, and backgrounds.

**Typography.** Claude is told to pick fonts that are beautiful, unique and interesting. Arial and Inter are named as generic fonts to avoid in favor of distinctive choices.

**Color and theme.** The entry reads:

```
- Color & Theme: Commit to a cohesive aesthetic. Use CSS variables for consistency. Dominant colors with sharp accents outperform timid, evenly-distributed palettes. Draw from IDE themes and cultural aesthetics for inspiration.
```

Here the prompt combines an implementation tool (CSS variables), a claim about which palettes work better, and two places to look for ideas.

**Motion.** Animations are to be used for effects and for micro-interactions. The preferred technique depends on the stack: CSS-only solutions take priority for HTML, while React work should use the Motion library when it is available. Effort belongs on high-impact moments. In the prompt's words, "one well-orchestrated page load with staggered reveals (animation-delay) creates more delight than scattered micro-interactions."

**Backgrounds.** Solid colors are treated as the default to move past, and the goal is atmosphere and depth. Three methods are offered: layering CSS gradients, using geometric patterns, or adding contextual effects that match the overall aesthetic.